**Include sensitive topics in memory** is a Claude setting that determines whether health-related context can be remembered. By default, Claude doesn't save health information to memory. When the user turns the setting on, Claude may remember health-related context from conversations. This matters for people who discuss Health Connect data in Claude for Android, a beta feature limited to US users on Pro, Max, and Ultra plans with Android 14 or later.